A backend engineer at a travel booking company has already chosen how to sync and has her server-to-server (S2S) OAuth app configured. Now she has several hundred articles in an outside content system and needs to know how they become something Zoom Virtual Agent can use.

In the partner-built Zoom plugin in anthropics/knowledge-work-plugins, the Virtual Agent Knowledge Base Sync Pipeline covers this in steps three and four of its typical flow. She first pulls the content from the external system and transforms it to the KB (knowledge base) article schema. She then upserts, meaning inserts or updates, three kinds of item into the Virtual Agent knowledge base: articles, tags and categories. The order is fixed in the flow: sync mode and OAuth setup come first, transformation follows, and the upsert works on the transformed content.